**My lead agent in Claude Managed Agents runs on a pricey model and wastes it on small, clearly defined chores. What's the feature for handing those down?**

A roster. It is the list in `subagents.predefined_agents` (up to 20 agents) on the `multiagent_20261001` type, and it suits well-scoped tasks that go to cheaper workers, or to specialists with their own system prompts and tools.

Each roster agent works in its own session thread, an event stream with a separate conversation history. You can list those threads and stream them to see what each delegate does. A roster doesn't rule out an advisor; the same agent can have one through the `advisor` member.

The type needs the `managed-agents-2026-04-01` beta header, which the SDK sets. On Amazon Bedrock, only the `coordinator` type is accepted and advisor models are not available.